**Porting a Bedrock call from Python to TypeScript: same import?**

*Python has `from anthropic import AnthropicBedrock`, so I assumed TypeScript uses a named import in braces.*

The class name matches, but TypeScript gets it as the default export of `@anthropic-ai/bedrock-sdk`. Here are both, calling Claude Opus 4.6 on Amazon Bedrock's US regional endpoint:

```python
from anthropic import AnthropicBedrock

client = AnthropicBedrock(aws_region="us-west-2")
message = client.messages.create(
    model="us.anthropic.claude-opus-4-6-v1",
    max_tokens=256,
    messages=[{"role": "user", "content": "Hello, world"}],
)
```

```typescript
import AnthropicBedrock from "@anthropic-ai/bedrock-sdk";

const client = new AnthropicBedrock({ awsRegion: "us-west-2" });
const message = await client.messages.create({
  model: "us.anthropic.claude-opus-4-6-v1",
  max_tokens: 256,
  messages: [{ role: "user", content: "Hello, world" }]
});
```

Models numbered 4.6 or lower don't support API version `2026-10-21` on Bedrock, so install with `pip install -U "anthropic[bedrock]<2"` or `npm install @anthropic-ai/bedrock-sdk@0`.